Substitution at egress is how a vault `environment_variable` credential protects a secret in Claude Managed Agents cloud environments. The agent's shell holds only an opaque placeholder, and the real value replaces it as the request leaves. Self-hosted sandboxes do not yet support this credential type. One limit applies even in the cloud: a client that validates a credential's format locally may reject the placeholder. The alternative in that case is a custom tool whose authenticated call runs on your host.